**Q: I turned on `forceRemoteSettingsRefresh` on a dev server that sits behind a proxy, and now nobody can start a Claude Desktop SSH session there. What did I break?**

The key is probably doing its job. With `forceRemoteSettingsRefresh` set to `true` in a remote machine's managed settings (its Claude Code MDM policy, or else its managed settings file), a session is refused when Claude Code can't fetch your organization's server-managed settings:

```json
{
  "forceRemoteSettingsRefresh": true
}
```

If the machine needs a proxy and Claude Code isn't set up to use it, no session can start there. Set up the proxy for Claude Code, and on other machines do that before you set the key. The key also applies to anyone who runs Claude Code in a terminal on that machine.